**Limited to your organization: opening the app up**

**Limited to your organization** is a value of the **Who can link** setting, found on an OAuth app's **Settings** tab in the Claude Console. An app with this value must be opened to other people to be ready for connector sign-up with Claude (beta). Doing so can stop members who aren't test users from signing in until Anthropic approves the app. When the value is **Test users only**, the step is different: add the test users.